Chart version 0.1.2 of `cma-sandboxes`, the Kubernetes setup for per-session Claude Managed Agents (beta) sandboxes, installs into the `cma` namespace like this:

```bash
helm install cma \
  oci://us-docker.pkg.dev/anthropic-public-registry/sandboxes/charts/cma-sandboxes \
  --version 0.1.2 \
  --namespace cma \
  -f cma-values.yaml \
  --wait
```

Your settings come from `cma-values.yaml`. Once the command finishes, run the preflight check from the install guide, found at `sandboxes/kubernetes/README.md` in the `anthropics/anthropic-cli` GitHub repository. The guide also covers setup and settings for each kind of cluster, upgrades, key rotation, and removal.